**Q: I'm new to reading the Claude changelog. I assumed the December 2026 update about accepting artifact invites with an existing account was filed as a change for company accounts, since it mentions company domains. Is it?**

No. The entry dated December 10, 2026, titled "Accept artifact invites with your existing Claude account", carries the account type Individual. Its other two labels are the product, Claude, and the feature, Artifacts. Company domains come up in the entry as a limit: company domain restrictions still apply when someone accepts an invite this way. The update itself lets a person accept an artifact invite with their existing Claude account when it was sent to an address they don't use with Claude, provided the artifact's owner is on a Pro, Max, or Ultra plan.